**Briefing: What the Remember Plugin Installs and What It Costs**

**What it is.** Remember appears among the plugins on the Claude marketplace. Its purpose is continuous memory for Claude Code, which it provides by extracting conversations, summarizing them and compressing them into tiered daily logs.

**What it adds to Claude Code.** The plugin installs a SessionStart hook and a PostToolUse hook. Hooks are pieces of automation tied to events, and these two run on their own in the background. Once Remember is installed, saving and restoring sessions happens through the hooks, and the user does not need to intervene.

**What code it includes.** Remember has two components behind the hooks. The first is a processing pipeline written in Python, which is responsible for three jobs: extraction, summarization and consolidation. The second is a set of shell scripts for orchestration, meaning that they coordinate the processing work. Locking and cooldowns are built into those scripts.

**What it costs.** The plugin's marketplace listing states that the typical cost is less than $0.01 per session save. The figure is the listing's own claim, it describes a typical case, and its unit is a single save of a session.